Auth flows (DCR/CIMD), writing tool descriptions, widget templates, manifest schemas and security hardening all come up when building MCP servers, but they do not fit in a skill's main instructions. Anthropic places them in separate reference files instead. Those files ship with every skill of the `mcp-server-dev` plugin, with the topics spread across its skills.